Kofi wants lean Cowork events for a simple usage dashboard. All the content checkboxes in his admin settings are already clear, but laptops with an old device policy still send tool arguments.

Clear checkboxes that were never saved don't count as a setting in Cowork monitoring (Team and Enterprise plans), so the devices' `otlpContentCapture` key decides alone for sessions that follow it. A saved **Content capture** selection counts as set even when every checkbox is clear, and a session that follows both settings then carries only content that both include, which is none.

When the checkboxes show and nothing is saved yet, Kofi goes to **Organization settings > Data and privacy** and, under **Monitoring**, clicks **Save with none selected**. That button shows once his other changes are saved, so he saves any pending edits first.